To trim costs late in long chats, a garden-design planner drops the request-wide effort setting once the hard layout decisions are made. The first request after the drop turns out to be the priciest in a while, with most of the history billed as cache writes.

That matches how a top-level effort change behaved in Anthropic's October 20, 2026 test on the Messages API (no tools, adaptive thinking, 5-minute cache, a breakpoint on the system prompt, automatic caching). In a conversation of about 101,000 tokens, only the 20,000-token system prompt was read from the prompt cache, and the other 81,000 tokens were rewritten. Direction made no difference: effort went to `low` on Claude Fable 5.1 and Claude Sonnet 5.5, and to `high` on Claude Opus 5.5 and Claude Haiku 5.5.

A per-message effort change in the same test read all 101,000 tokens and wrote none, so it suits the planner better.